An authorization server supporting Client ID Metadata Documents has three SHOULD-level duties in Model Context Protocol (MCP) version 2026-07-28. It SHOULD fetch the client's JSON metadata document when it encounters a URL-formatted `client_id`. It SHOULD cache that metadata while respecting HTTP cache headers. It SHOULD follow the security considerations in Section 6 of the IETF Client ID Metadata Document draft and in MCP's own Client ID Metadata Document Security guidance.